Before evaluating Claude's classification prompts from Anthropic's claude-cookbooks repository, a machine needs two prerequisites: node.js and npm. They are needed because the evaluation runs on Promptfoo, which can be either installed through npm or executed directly through npx. Of these two options, the instructions in `capabilities/classification/evaluation/README.md` use npx, as seen in the command that starts the evaluation:

```
npx promptfoo@latest eval
```